Grace, a game developer, had Claude Code investigate a physics bug in the background. The latest output surprises her, and she wants to read the entire exchange and work with Claude directly for a while.

Claude Code's agent view, the research-preview screen opened with `claude agents`, calls this attaching. Grace selects the session's row and presses `Enter` or `→`. The session takes over the terminal as a full interactive Claude Code session, with the full conversation available instead of the short excerpt that the `Space` peek panel shows.

When she has finished steering, she detaches by pressing `←` on an empty prompt, which returns her to the table of sessions. Keyboard shortcuts in agent view may change as the feature evolves.